# Short glossary for starting EFS on AWS or Google Cloud

The terms below come up when a company begins offering Enterprise Frontier Safeguards (EFS) to its customers on Claude Platform on AWS or Claude Models on Google Cloud (Anthropic managed). Each entry describes the rule on those two platforms.

**Approved company.** A company with this status has no access request to file for EFS on either platform. Its setup opens with acceptance of the terms.

**Admin.** This is the role that accepts the EFS terms. A developer who is planning the rollout and lacks the role should hand that task to an admin.

**Grants or Programs page.** This Claude Console page is at https://platform.claude.com/settings/grants. It holds the **Open Verification Portal** button, which the admin clicks to begin accepting the terms.

**Verification Portal.** The portal is where the terms for offering EFS to customers get accepted. Once it is open, the instructions split by platform. One set is titled "Accept the terms on Claude Models on Google Cloud (Anthropic managed)" and the other "Accept the terms on Claude Platform on AWS". The admin follows the set for the platform that the company uses.

**Internal organization.** This is the organization in which a company's own team does its work. Getting EFS for that work on these platforms means contacting the Anthropic account team instead of using the portal.

Read together, the entries give two routes. For customer-facing EFS, an admin of an approved company goes to the Grants or Programs page, opens the portal, and follows the platform's instructions. For the company's own team, someone contacts the account team.